# McAfee in the Claude Marketplace: A Briefing

**What it is.** McAfee is a listing in the Claude marketplace on claude.com, found at https://claude.com/marketplace/plugins/mcafee. Its one-line description reads "Instant scam protection for messages, links, and more", and the page carries an "Add to Claude" link.

**What it claims to do.** According to the listing, McAfee brings real-time scam detection directly into Claude. The stated purpose is that users know what to trust before they click, so the check comes ahead of the click and takes place during a chat.

**What a user supplies.** The listing names four kinds of suspicious material that a user can share:

- emails
- texts
- social messages
- links

**What comes back.** For shared material, the listing promises three things: instant analysis, clear explanations of the risk, and guidance on what to do next. The response is therefore described as covering both why an item may be risky and what step should follow.

**Tools.** The McAfee listing shows three tools, under these exact names:

```
check_email_for_scam
check_text_for_scam
check_website_url
```

The first two names end in `_for_scam` and refer to an email and a text. The third refers to a URL, which is the address of a website. The listing thus names four kinds of input and three tools, and no tool name mentions social messages.

**Whose claims these are.** The descriptions of real-time detection, instant analysis and clear explanations all come from the McAfee listing itself.